# Case study: one bug-fix thread with Claude Tag

An engineer in a Slack channel tags `@Claude` about a failing export job. Claude Tag runs the task as a session tied to that thread, and everything it produces lands in the same thread.

Her first question is small: which module handles exports? Claude answers with a reply, the plain Slack message it uses for questions and short results. She next posts a CSV of job durations and asks for a plot, and a chart arrives as an attachment, the form used for data, images, and generated documents. Two other forms exist. Had she wanted a standing report, a digest, or an index, the fitting one is a page kept current, edited in place over time. A dashboard, prototype, or report can be a hosted page.

She asks for the fix, and partway through Claude replies that it can't reach a domain it needs. Reporting an obstacle is its usual behavior. Silence lasting well past what the task should take would have meant something else, a stuck session.

An admin responds with two changes, adding a domain rule and revising the custom instructions. Only the first affects this thread. Domain rules and connectors are enforced on every request, whereas skills, plugins, and custom instructions were locked in when the thread began.

Claude finishes, and the result takes the usual shape for code work: a draft pull request opened under the Claude GitHub App, linked in the thread. For her next task the engineer starts a new top-level thread, which picks up all configuration changes, including the revised instructions.